**When one request crosses the perimeter boundary**

*Q: Claude runs a BigQuery job in a project outside our VPC Service Controls perimeter, and the job reads a dataset inside it. We use a Claude Tag Google Cloud identity connection and already added ingress rules. Is that enough?*

No. A single request that uses resources both inside and outside the perimeter also needs an egress rule. Keep it narrow by allowing only these:

- The identity that calls the Google API, meaning the service account, or the federated identity if the connection doesn't name a service account.
- The API that the request uses.
- The outside project that the request uses.

Be aware of what this permits: the egress rule lets that identity move data out of the perimeter to that project, within its IAM roles.